# Worked example: an on-brand car configurator in Bolt

A product manager wants a prototype of a car configurator that matches the company's design standards, and does not write code. Bolt's design system agent, which StackBlitz built on the Claude Agent SDK, is meant for this case: it lets product managers and designers generate production-ready, on-brand prototypes with no coding. The timings below come from Anthropic's case study of Bolt.

1. **Generate the design system once.** The team connects its design sources, and the agent begins an autonomous research phase. The run takes between 40 minutes and an hour and a half, depending on how many sources are connected, and averages about 53 minutes.
2. **Browse the result.** The company's components, sections and pages now appear in Bolt as a single browsable library.
3. **Select and prompt.** The product manager picks the indexed design system and asks Bolt for the car configurator. What Bolt builds follows the company's actual components, typography and spacing. A prototype takes roughly five minutes, any team member can request one, and the number is unlimited.
4. **Let the agent review itself.** A review loop checks the output. Dominic Elm, Founding Engineer at StackBlitz, likened it to a developer verifying work against a Figma file: "You build something and then you check again: does this match what it's supposed to look like?"
5. **Hand off.** The case study says that minimal engineer rework is needed to ship.
6. **Reindex after changes.** Bolt is deliberately not the source of truth for the design system. When the team revises the system on its side, it reindexes in Bolt and the agent performs an incremental update.